**Q: Our agency uses Serpstat, not Semrush. I figured the Windsor.ai for Organic Traffic plugin wouldn't read our data. Am I wrong?**

You are, because Serpstat is one of the tools named for the plugin's `seo-tools` skill. That skill reads SEO tool and webmaster data through Windsor.ai: rankings, keywords, backlinks and competitors from Semrush, Ahrefs, SE Ranking and Serpstat. It also reads search performance from Bing Webmaster Tools and data from PageSpeed Insights. The `seo-tools` skill is one of six included with Windsor.ai for Organic Traffic in the Claude marketplace.